**Q: Our users keep running into rate limits with no notice at all, which makes for unhappy support emails. Does the Python Agent SDK give any heads-up that we could show them first?**

Yes. The Python Agent SDK (`claude-agent-sdk`) emits a `RateLimitEvent` message when rate limit status changes, for example from `"allowed"` to `"allowed_warning"`. It has two intended uses: warning users before they hit a hard limit, and backing off when the status is `"rejected"`. The status is on the event's `rate_limit_info` field:

```python
def on_rate_limit(event):
    status = event.rate_limit_info.status
    if status == "allowed_warning":
        print("You are approaching the rate limit.")
    elif status == "rejected":
        print("Rate limit hit. Backing off.")
```

Call a handler like this whenever a `RateLimitEvent` arrives. A change in status is what triggers the event.